# Choosing a Zoom OAuth flow: a decision guide

The partner-built Zoom plugin in Anthropic's knowledge-work-plugins GitHub repository includes a rest-api skill with an authentication-flows guide. That guide starts from one rule: every request to the Zoom REST API must be authenticated with OAuth 2.0. What remains to decide is the flow, meaning the procedure by which an app obtains its access token. The guide lists four supported flows, and the kind of app points to one of them.

**Is the app backend automation, a bot or an integration?** Choose Server-to-Server OAuth. This flow involves no user interaction at all, and the guide recommends it for backends, calling it best for automation, scheduled tasks and backend services.

**Is it a user-facing web app?** Choose Authorization Code. The user goes through a consent flow before the app gets access.

**Is it an SPA (single-page app) or a mobile app?** Choose Authorization Code + PKCE. The interaction is again a user consent flow.

**Is it a TV or IoT device, or a CLI (command-line) tool?** Choose Device Code. Here the user enters a code on a separate device.

Seen from the user's side, the four flows fall into three groups: one needs nothing from a person, two ask for consent, and one asks for a code to be entered on another device. A scheduled task with nobody present therefore fits Server-to-Server OAuth, while a command-line tool fits Device Code.

Once the flow is chosen, the guide sends readers to the zoom-oauth skill for full code examples, token storage and production patterns.